**A cross-session message was reported as sent but never read**

On older Claude Code builds, a message to another session on the same machine could be reported as sent even though the recipient discarded it unread. Two cases behaved this way: a message that was too large, and a send in a rapid burst that exceeded the receiving session's rate limit. If you see that symptom, check your Claude Code version. The false report affected oversized messages in versions earlier than v2.1.235 and rate-limited sends in versions earlier than v2.1.236.